**Q: Our team runs on Claude Platform on AWS. How do we change the usual skill version upload request so that it goes there?**

Three things change in the beta Create Skill Version call: the host includes your AWS region, the bearer token is `$ANTHROPIC_AWS_API_KEY`, and the request adds an `anthropic-workspace-id` header.

```bash
curl https://aws-external-anthropic.$AWS_REGION.api.aws/v1/skills/$SKILL_ID/versions \
    -H 'Content-Type: multipart/form-data' \
    -H 'anthropic-version: 2026-10-21' \
    -H "Authorization: Bearer $ANTHROPIC_AWS_API_KEY" \
    -H "anthropic-workspace-id: $ANTHROPIC_AWS_WORKSPACE_ID" \
    -F 'files[]=@/path/to/file'
```

The path `/v1/skills/$SKILL_ID/versions`, the header `anthropic-version: 2026-10-21` and the multipart `files[]` upload are the same as on `api.anthropic.com`. The uploaded files must be in one top-level directory that has a SKILL.md file at its root.